**Variables that stop at the allow-list**

Grace added new environment variables to her runner for the auto mode update, then remembered that her launch script hands Claude Code only a fixed list of names. Anything off the list never arrives. The script is a wrapper on a Claude Code self-hosted runner, which runs cloud sessions inside her network (public beta on Team and Enterprise plans).

Auto mode's checks are moving from Claude Code to the server, with runners to be updated before February 16, 2027, and checking the wrapper script is one of the steps. If it passes only certain environment variables to Claude Code, the list needs `CLAUDE_CODE_AUTO_MODE_SERVER` plus any connection variables copied from repository settings to the runner. Grace had copied a proxy and a certificate setting, so she adds three names:

```
CLAUDE_CODE_AUTO_MODE_SERVER
HTTPS_PROXY
NODE_EXTRA_CA_CERTS
```